Claude Opus 5 is built for complex agentic coding and enterprise work. It is a drop-in upgrade from Claude Opus 4.8 at the same $5 input / $25 output per million tokens, half the cost of Claude Fable 5.1, though the Fable models remain the highest-capability tier. Its 1M context window is both default and maximum, and output reaches 128K tokens. The prompt-cache minimum is 512 tokens, against 1024 on Opus 4.8. Fast mode is offered on the Claude API only, and Claude Opus 5 has its own rate-limit bucket, apart from the combined Opus 4.x pool.